A returning customer expects a support agent to know about the problem reported in an earlier conversation. For that, a Claude Platform agent needs state that carries over from one session to the next, while its remaining tools keep doing the actual work. One extra entry, placed in the `tools` array that already holds those tools, provides it:

```json
{ "type": "memory_20250818", "name": "memory" }
```

The same entry serves a project assistant that must recall what was decided a week ago. It declares the memory tool.